# Code review: running streamed strict tool calls too early

**Context.** An agent on the Claude API streams responses and marks its tools `strict: true`, the strict tool use setting that makes inputs follow each tool's JSON Schema. The submitted stream handler executes a tool as soon as that tool's `tool_use` block receives `content_block_stop`. It then appends every block it saw to the conversation for the next request.

**Comment 1: a closed block is not permission to run.** Hold all calls until the stream is over, then test two conditions: the stream ended with `message_stop`, and the stop reason is `tool_use`. Run the calls only when both are true. Following any other stop reason or an `error` event, the final call might be incomplete, and even blocks that closed normally are unsafe to execute.

**Comment 2: the handler waits for an event that may not come.** A strict call can break off after some of its input has been delivered. Its block never gets `content_block_stop`, the input is truncated, and no later block arrives. The handler has to cope with a stream that finishes while a block is still open.

**Comment 3: open blocks leak into history.** When a call is unfinished, the stream closes with `stop_reason: "schema_enforcement_failed"`, an early stop like `max_tokens`, or an `error` event. The open block must not go back in the following request. A response that stopped with `schema_enforcement_failed` should be discarded altogether.

**Comment 4: incremental input is assumed.** The progress display expects parameters to arrive singly. A strict tool's input can also land in one piece when the call ends, and the block only begins once its first input is ready. Please support both deliveries.